**Where do files end up when someone adds them on a project's page in Claude Desktop on 3P?**

Adding files on a project's page works in Claude Desktop 20.3155.0 or later on third-party (3P) deployments. The app creates a folder under `~/Claude/Projects/`, keeps the files there, and adds that folder to the project. A Chat conversation inside the project can list and read project folders but can't change them.

One exception involves `allowedWorkspaceFolders`, the administrator setting that limits which of a project's folders Claude reads. If it's set and the list doesn't allow the folder under `~/Claude/Projects/`, Claude Desktop 20.24353.0 or later keeps the files in a folder that is on the list instead.